SEP-2148, the MCP Contributor Ladder created 2026-01-15, requires sponsors from different organizations for Member nominations in the Model Context Protocol project, a rule it calls two-organization sponsorship. The requirement has three aims: it prevents organizational capture of the contributor base, it ensures that contributors are recognized beyond their own employer, and it keeps diverse perspectives in advancement decisions.